Biological specimen collection and laboratory evaluations are covered in Section 8.2 of the clinical trial protocol template in the anthropics/healthcare clinical-trial-protocol skill. The template asks for specific test components and the estimated volume and type of specimens needed for each test. It also asks writers to specify laboratory methods that provide for appropriate longitudinal and cross-sectional comparison, such as a consistent method throughout the study or a single central laboratory for multi-site studies. If more than one laboratory will be used, the protocol specifies which evaluations each one performs.